**I passed my Tunnels API token with `--set api.token` when installing the MCP Tunnels Helm chart, so it never got stored anywhere. I can skip revoking it, right?**

No, you still need to revoke it. Using `--set api.token="$API_TOKEN"` keeps the token out of your values file, but Helm records it anyway in the release history, which lives in Secrets named `sh.helm.release.v1.*`. Kubernetes does not encrypt Secrets at rest by default, so the token can be recovered from the cluster for as long as it remains valid. Revoking it after the install finishes closes that exposure, and nothing breaks, because the MCP Gateway has no runtime need for the token. MCP Tunnels, which connects Claude to MCP servers in a private network, is in private beta.